**Common SMART on FHIR authorization errors**

`invalid_token`, `insufficient_scope` and `access_denied` are the common SMART on FHIR authorization errors listed in the fhir-developer skill of Anthropic's Claude for Healthcare plugin. One uses HTTP status 401 and the other two use 403:

| Status | Error | When |
|---|---|---|
| `401` | `invalid_token` | Token expired, malformed, or revoked |
| `403` | `insufficient_scope` | Valid token but missing required scope |
| `403` | `access_denied` | Resource outside patient compartment |